**Fallback model chains apply to subagents**

The fallback model chain in Claude Code, configured with the `--fallback-model` flag or the `fallbackModel` setting, covers subagents as well as the main conversation. When a subagent's request fails over, Claude Code tries the configured fallback models in order, and the subagent continues on the model that accepts the request. The model of the main session is unchanged.